# Code Review: Tool and Web Access Errors in a Claude Messages API Client

The Python function under review turns a parsed error body from `POST /v1/messages` into advice for a developer whose agent uses web search, web fetch and MCP servers.

```python
def advice(body):
    code = body["error"]["details"]["error_code"]
    if code.startswith("tool_"):
        return "Rename the tool"
    if code in ("domain_not_allowed", "organization_url_fetch_disabled"):
        return "Edit allowed_domains"
    return "Retry"
```

**Comment 1: the `tool_` prefix merges two causes.** `tool_name_conflict` means a tool made available in `messages` takes a name already held by an available tool of another kind or of another MCP server. `tool_reference_unresolved` means a tool change or MCP tool listing refers to a tool or MCP server that is not defined at that position in the conversation. The prefix also misses `available_tools_limit_exceeded`, returned when the tools available after a message exceed a limit on number or size.

**Comment 2: only one of the two web codes involves `allowed_domains`.** For `domain_not_allowed`, the list on a web search or web fetch tool includes a domain these tools may not use for the request; remove the entries named in the error's `domains` field and retry. With `organization_url_fetch_disabled`, Anthropic has turned off URL image and document sources, the `web_fetch` tool and `mcp_servers` for the organization, so the request cannot use them.

**Comment 3: "Retry" is wrong for configuration gaps.** `inference_geo_required` arrives when the request sets no `inference_geo` and the workspace has no default inference geo the request can use. Set `inference_geo` on the request or set the workspace's default.

Every code above has HTTP status 400.